**Two words for the entries in a Claude message's content list**

The `content` list of a Claude assistant message can hold several entries when tools are in use, for instance one with explanatory text and one with the details of a tool call. Those entries are known as blocks, as in text block and ToolUse block. Developers working with Claude, including on Google Cloud's Vertex AI, may also see a second word for the same entries: blocks are also called "parts".